Accenture, Cox Communications' strategic transformation partner, chose to expand the foundation Cox already had instead of imposing a top-down AI program. It seeded champions across Cox's different technology stacks and trained teams to train others. Accenture then built the products, namely the marketing and sales agents and the harnesses with context and data systems. Cox directed the work toward its highest-value priorities. These roles are described in the Claude customer case study dated June 29, 2026.